Signals of dissatisfaction from real users powered a development flywheel, according to the description of a Code w/ Claude Tokyo session. The flywheel, in that account, grew out of an evaluation (eval) system that was replayable and driven by rubrics. This claim about the system's evolution belongs to the description of the session found at claude.com/code-with-claude/session/tyo-ext-evals-for-taste.